**Q: Can a user dodge a Claude Desktop auto-update forever by keeping the window in front? And can I switch off any forced restart?**

No on both counts. If a downloaded update still isn't installed 72 hours after the download, Claude Desktop restarts itself. By default it first waits for 10 minutes of user inactivity, and a notification appears one minute before the restart. This enforcement is always on for automatic updates.

The 72 hours count only while the app is open and the computer is awake, so a laptop that sleeps overnight or over a weekend takes more than three calendar days to reach the limit. The enforced restart also waits while Claude is working on a task or the update server gives no answer.